A board member at a small charity wonders whether other grant makers also struggle to treat every candidate fairly with few staff. Anthropic's case study on Brian Impact Foundation describes that exact strain. Like most nonprofits, the foundation ran on a lean team: just 13 people managed millions of dollars in grants. Soomin Syd Kim, the foundation's project director, explained the limit plainly: "Even though you try your best to go through every candidate in a very equitable way, you run out of time and resources." That shortage is the problem her team set out to address with generative AI and Claude.